**Q: Path points at a folder. Same treatment for every memory write command?**

No, it depends on the command. In a handler for the Claude API memory tool (`memory_20250818`), which your application implements to run Claude's file requests, a directory such as `/memories/projects` is treated as follows:

| Command | Directory behavior |
|---|---|
| `delete` | Removes the directory and all its contents recursively |
| `rename` | Renames the directory |
| `str_replace` | Returns a "file does not exist" error |
| `insert` | Returns a "file does not exist" error |

One directory is an exception to the first two rows: the `/memories` root. Reject a `delete` whose `path` is the root and a `rename` whose `old_path` is the root.